**Which Claude plans and apps include Research**

Research, the Claude feature that runs multiple searches and returns a thorough, cited answer, is available to users with a paid Claude plan. Four plans qualify: Pro, Max, Team, and Enterprise. Subscribers on any of them can use Research in Claude on the web, in Claude Desktop, or in Claude Mobile. Web search must also be turned on, since Research does not function without it.